A startup founder built his prototype against a SingleStore database on his own laptop. Launch is a few weeks away, and he wants the database hosted in the cloud where real customers' traffic can reach the product.

The SingleStore plugin for Claude Code has a skill for this situation, `singlestore-cloud-deploy`. It is meant for use when a user wants to deploy SingleStore to the cloud, go to production, use SingleStore Helios, host a managed SingleStore service, create a Helios cluster, or migrate from a local SingleStore.

The founder's plan matches several of those cases at once: he is going to production, deploying to the cloud, and migrating from a local SingleStore. Among the plugin's three skills, `singlestore-cloud-deploy` is the one whose stated purpose covers that move.